The invoice-chase skill in Anthropic's Small Business plugin includes a gentle-reminder example written for a customer who has paid past invoices on time. Among its stated reasons that the email works is a single call to action, meaning the reader is asked to do one thing, which here is to use one payment link. It also credits brevity, noting that the message is "Short. No lecture, no policy statement."